Agent Approval Check, a GitHub Action in anthropics/claude-code-action, accepts two kinds of human approval: a normal GitHub Approve review, or a comment `/approve <sha>` naming the current head commit in 12–40 hex characters. The comment route lets the PR author, who can't approve their own PR in GitHub's UI, vouch for commits an agent pushed on their behalf. The author still needs write access, so a fork-PR author without it cannot self-count. The author counts as one approval, and the rest must come from other reviewers with write access.